A scientific director has to present a recommendation to an investment committee, and he knows the first question will be "where did that number come from?" He is wary of any answer he cannot follow back to its origin.

DrugBank addresses this concern in its Claude marketplace listing for the DrugBank plugin. According to DrugBank, its Biopharma OS is built from decades of continuous curation and links scientific and commercial data into one deeply connected knowledge graph, a structure in which records are tied to one another. DrugBank says this gives deterministic results that can be traced back to the source.

For the director, that claim is the reason to run his drug, target and pipeline questions through the DrugBank plugin in Claude: the results come from curated, linked data, and DrugBank says each can be followed to where it originated. An active Biopharma OS account is required.